**Buffered responses and stripped pings in front of Claude Code**

A gateway that collects a complete response from the provider and only then hands it to Claude Code is misconfigured, and so is one that drops keep-alive pings along the way. Claude Code needs each server-sent event relayed at the moment the gateway receives it, pings included. This is the "stream responses" requirement, which applies to every LLM gateway product an organization rolls out for Claude Code.